**Connecting a Slack Enterprise Grid to Claude Tag**

Connecting an Enterprise Grid, which an organization owner does, sets up a batch of the Grid's Slack workspaces in Claude Tag: up to 200, shortly after the connection rather than at the same instant. Connecting a single workspace sets up that workspace when the owner connects it. "Set up" means that Claude Tag holds a settings record, which gives the workspace an ID in the Claude Tag API (beta, Claude Enterprise organizations only).